Students using a flashcard generator say that decks take a different amount of time since the weekend, and the bill has shifted. The only commit replaced `claude-opus-5-5` with `claude-fable-5-2`, and no request has failed.

The requests never set `effort`, the parameter that controls how deeply the model thinks. Claude Opus 5.5 defaults to `medium` and Claude Fable 5.2 defaults to `high`, so each call now runs one level higher. Stating the level removes the surprise:

```python
output_config = {"effort": "medium"}
```

The value shown simply reproduces the old default. To choose properly, the developer re-runs the effort sweep, a comparison of levels on the app's own evals, and then re-baselines cost and latency. System prompts, skills and other instructions carried over from Claude Opus 5.5 should be reviewed as part of the same migration.